**Listing several names in `betas`**

`betas` and its per-language equivalents in the Claude SDKs accept multiple beta names, each enabling one experimental Claude API feature. Every feature is listed separately, as shown here with the placeholder names `feature1` and `feature2`:

| Language | Syntax |
| --- | --- |
| Python | `betas=["feature1", "feature2"]` |
| TypeScript, Ruby | `betas: ["feature1", "feature2"]` |
| PHP | `betas: ['feature1', 'feature2']` |
| C# | `Betas = ["feature1", "feature2"]` |
| Go | `Betas: []anthropic.AnthropicBeta{"feature1", "feature2"}` |
| Java | `.addBeta("feature1").addBeta("feature2")` |
| Rust | `.betas(["feature1", "feature2"])` |